The command `ant beta:agents:versions list` reports the versions of one Claude Managed Agents agent, identified through `--agent-id`. It belongs to `ant`, the command-line tool for the Claude API. The ID can be captured from an earlier command instead of being typed. Here the agent list is reduced to bare IDs, `head -1` keeps the first result, and the variable supplies it to the versions command, which uses `--format jsonl`:

```bash
FIRST_AGENT=$(ant beta:agents list --transform id --raw-output | head -1)

ant beta:agents:versions list --agent-id "$FIRST_AGENT" --format jsonl
```